Sun-hee's game studio is about to open its leaderboard endpoints to outside developers. She wants the vulnerability check on that code to dig deeper than usual, and she is hunting for a place to set that.

In the Claude Security plugin for Claude Code, the depth of a scan is its scan effort, which is `low`, `medium` (the default), or `high`. She sets it by naming the level in her request at the Claude Code prompt. For one part of the codebase, she types:

```text
/claude-security scan my public API code at high
```

The same wording works for a set of changes. When Sun-hee wants her current branch examined at the deeper level before merging, she enters:

```text
/claude-security scan my branch at high
```